**Q: I'd expect that if a raised goal gets disproved in a math-proof siege run, the disproof is double-checked and reported as the final answer. Yes?**

No on both counts. In `/math-proof:siege`, a raised goal is a more significant statement the judge adopts after proving an earlier goal. The plan brief says a refuted raised goal is not the run's verdict, and its refutation needs no verify queries, because that checking is meant for a goal the run may conclude on. The judge records the refutation in the claims ledger, naming the refuting file, with a line of this form:

```
REFUTED: [GOAL] …
```

Below it, the judge re-states the goal proved earlier and concludes on that result.